**Granting edit permission once results are in**

Tests have run, two failed, and you want Claude to start changing files without touching the top-level system prompt, which stays fixed on models with preserved thinking. Send the assistant turn back whole, then the tool result, then your instruction:

```json
[
  { "role": "assistant", "content": [
    { "type": "thinking", "thinking": "", "signature": "..." },
    { "type": "tool_use", "id": "toolu_01", "name": "run_tests", "input": { "path": "tests/" } }
  ] },
  { "role": "user", "content": [
    { "type": "tool_result", "tool_use_id": "toolu_01", "content": "2 failed, 48 passed" }
  ] },
  { "role": "system", "content": "Plan mode is off. You can edit files." }
]
```

That final entry is a system message, available on Claude API models that accept them. Leave it in place on later requests.